The standard Claude API error shape is the format that the Admin API uses for failures on its Claude Enterprise user-management endpoints, which cover members, invites, groups and custom roles. These endpoints have no error format of their own. Whether a request comes back as a 400 because it tried to assign an administrative role, or as 429 Too Many Requests because it went over a rate limit, the body follows the same structure as other Claude API errors.